**Ignored fields in skills served over MCP**

Setting `allowed-tools`, `hooks`, or `model` in a skill's `SKILL.md` has no effect when an MCP server serves that skill to Claude, which ignores fields such as these. Stripping them from the skill's `skills/list` entry is still a mistake. The entry has to repeat every field in the file's header with the same value, ignored ones included, and the member that holds this copy is `frontmatter`.